**Q: When a tool call fails in my MCP server, I was going to have the error tell the agent what to try next. Is that in line with Anthropic's guidance?**

It is. Anthropic's mcp-builder skill, a guide in the anthropics/skills repository for creating MCP (Model Context Protocol) servers, lists "Actionable Error Messages" among the principles of modern MCP design. Its wording is: "Error messages should guide agents toward solutions with specific suggestions and next steps."

An actionable message in this sense goes beyond reporting that something failed. It points the agent toward a solution, makes a specific suggestion and names the next steps. The skill raises this during its first phase, Deep Research and Planning, before implementation begins.